A Safety Case is what automated safety monitoring in Anthropic's Enterprise Frontier Safeguards (EFS) creates when it finds a risk. It is produced for the customer to review. Customers can read Safety Cases from their own cloud storage or through an API, and they can integrate them with security information and event management systems. Safety Cases do not include inputs and outputs.